An administrator who pushed Claude Code settings to employee laptops might expect cloud sessions to follow them, but they don't. A Claude Code cloud session runs in a cloud environment, and anything delivered to the device through MDM or through managed settings files never gets there. When the organization routes sessions to a self-hosted environment, there is a file-based option: those sessions also read the managed settings file included in the runner image.